**Reading the identifiers in an EFS deployment on Google Cloud**

Four kinds of ID turn up when a platform (a company that serves Claude to its own end customers) runs Enterprise Frontier Safeguards (EFS) on Claude Models on Google Cloud (Google managed). EFS is in beta, or Preview in Google Cloud's terms.

**`elst_`** marks an eligibility list. The platform downloads Anthropic's list, matches the end customer against it, and keeps the list's ID. An end customer who isn't on the list is a question for the Anthropic account team.

**`wrkspc_`** begins the workspace ID in the call below, which must be the ID of the platform's default workspace.

**`uprof_`** marks a user profile, which each end customer has one of. For a new end customer who uses the platform's product and bucket, a single Python SDK call takes the first two IDs, creates the profile and marks it as eligible:

```python
import anthropic

client = anthropic.Anthropic()

profile = client.beta.user_profiles.create(
    name="Example Co",
    policy_attestations={
        "efs_edc_20261119": {
            "type": "list",
            "eligibility_list_id": "elst_011CZkZEw1jJdr7oATSiWoB2",
        },
    },
    workspace_id="wrkspc_01JwQvzr7rXLA5AGx3HKfFUJ",
    betas=["platform-efs-attestation-2026-11-05"],
)
print(profile.id)
```

Holding a `uprof_` ID isn't enough to start sending requests. The platform first calls `client.user_profiles.retrieve(profile_id)` and reads `programs.efs.status`, spelled `Programs.Efs.Status` in C# and Go. Requests wait for `active`. With `pending` the platform looks again later, and with `rejected` EFS is closed to that end customer.

**A UUID** identifies a Safety Case, which appears when automated review finds possible misuse. On Google Cloud this ID has no `rvc_` prefix, one of three departures from Claude Platform. The other two are that bucket paths omit the organization ID and that there is no Safety Cases API.